The Flint plugin in the Claude plugin marketplace accepts requests in two ways once the user has authenticated. The user can ask conversationally, or can call the plugin's skill directly with `/flint:edit-site`. The listing's example requests include a direct call to the skill and a conversational request:

```
/flint:edit-site Add a pricing page with three tiers to my site
```

```
Publish my site
```